# Code review: a compaction request in Rust

A teammate submitted this request for a chat service built on the Claude API Rust SDK (`anthropic` crate) with `claude-opus-5-6`. It is meant to use compaction, a beta feature.

```rust
use anthropic::types::beta::messages::{
    BetaCompact20260112Edit, BetaContextManagementConfig, BetaMessageParam, MessageCreateParams,
};

let params = MessageCreateParams::new("claude-opus-5-6", [BetaMessageParam::user("Hello")], 16000)
    .context_management(BetaContextManagementConfig::new().add_edit(BetaCompact20260112Edit::new()));
let message = client.beta().messages().create(&params).await?;
let history_entry = message.text(); // saved for the next turn
```

**What is right.** The types come from `anthropic::types::beta::messages`, the call goes through `client.beta().messages()`, and `context_management` receives a `BetaContextManagementConfig` holding a `BetaCompact20260112Edit`. That is the correct way to switch compaction on.

**Missing header.** Compaction requires the beta header `compact-2026-01-12`. In this SDK, setting a beta field never attaches the header, so `add_beta()` has to be called explicitly.

**Lossy history.** Saving `message.text()` throws away the compaction blocks in the response. The full message should be appended instead, which preserves them.

The revised version:

```rust
let mut params = MessageCreateParams::new("claude-opus-5-6", [BetaMessageParam::user("Hello")], 16000)
    .add_beta("compact-2026-01-12")
    .context_management(BetaContextManagementConfig::new().add_edit(BetaCompact20260112Edit::new()));
let message = client.beta().messages().create(&params).await?;
params = params.add_message(message);
```

`params` is now declared `mut` because `add_message` returns the updated parameters, which are assigned back. The next user turn is appended to the same value with another `add_message` call.